A ski-resort concierge app wants each conversation to open already knowing today's lift status. The developer builds the opening batch with a system-level note and a pre-fetched snow-report tool result ahead of the guest's question.

Neither item can go there. The `initial_events` array, which seeds a Claude Managed Agents (beta) session at creation, accepts just `user.message` and `user.define_outcome`. It does not accept `system.message` or any tool-result kind, such as `user.custom_tool_result`, and validation is all-or-nothing.

The lift status fits in an opening user message:

```json
"initial_events": [
  { "type": "user.message", "content": [{ "type": "text", "text": "Lifts 1-4 are open. Which run suits a beginner?" }] }
]
```

After creation, a `system.message` can be sent with `client.beta.sessions.events.send` (Python or TypeScript). That works only when the agent's primary model supports it, as Claude Opus 4.8 and later do and Claude Sonnet 5 does not.